Searching for a Go edition of the Agent SDK turns up nothing, because it is not yet available for that language. Go programs still have access to Claude through the Claude API Go SDK, installed with `go get github.com/anthropics/anthropic-sdk-go/v2`. That SDK supports the Claude API itself, and for tool use it offers beta support under the name `BetaToolRunner`.